`DELETE /credentials/{credential_id}` removes a credential from a Bundle and reports the removed credential's ID in `bundle_credential_id`. The SDKs spell that field `bundleCredentialId` in Java, `bundleCredentialID` in PHP, and `BundleCredentialID` in C# and Go. The same path with the `POST` method updates the credential and returns it. Both requests belong to the Claude Tag API (beta, Claude Enterprise organizations only) and sit under `https://api.anthropic.com/v1/organizations/claude_tag/bundles/{bundle_id}`.